**Reaching IAP-protected hosts through the self-hosted Agent Proxy**

For hosts behind Google Cloud's Identity-Aware Proxy (IAP), Claude Code's self-hosted Agent Proxy creates ID tokens from a key that you store on its side. The secrets file entry needs two kinds of host in `allowed_hosts`, the list that limits where a secret may go: `oauth2.googleapis.com`, and each destination that receives the tokens. Save the key file on a single line, either as JSON or encoded as base64. The credential type that works this way is the Google Cloud service account key.